**Q: Can I keep the old bucket name? The customer's earlier user profile is gone, they have a current one, and bucket activation keeps getting refused.**

No, the recovery uses a new bucket name. In Enterprise Frontier Safeguards (EFS), activation of a customer's bucket can be refused after the platform deletes that customer's user profile. To fix it:

1. Delete the bucket's registration.
2. Register the customer's bucket again, this time with their current user profile and a new bucket name.
3. Give your customer the new file and commands from **Finish setup**.

Tell the customer to expect that last handoff, since they get a new file and new commands from you as part of the repair.